**Q: What's Notion's stated goal with AI agents, and where does Claude fit in?**

A: Notion product manager Eric Liu put the goal this way in a Q&A with Anthropic: "We want Notion to be the best collaboration platform for agents and teams." Part of that mission, he said, is bringing the best agents to work natively in Notion, and he placed Claude at the top of that list. By his account, Claude was the number one external agent people wanted to use in Notion. The company brought Claude into the product through External Agents, a feature built on Anthropic's Claude Managed Agents.